**How custom tool calls reach your code in Claude Managed Agents**

Anthropic runs the agent loop in Claude Managed Agents, yet an agent with custom tools still leaves work for the application. Whenever the agent calls a custom tool during a session (a single run), the call is delivered as an event, and the application's runtime code is responsible for handling every one. The event type to watch for is `agent.custom_tool_use`.